Adding `send_to_user`, a tool that displays its input to the user exactly as written without ending the agent's turn, pays off when the UX depends on verbatim content mid-task. Fitting cases for a Claude Fable 5 agent include a generated code snippet, a drafted message, a progress update with specific numbers, and a direct reply to a question asked mid-loop. An agent that merely narrates routine progress typically does fine with the model's own summaries. Narration and internal reasoning should stay out of the tool, because over-calling it for such content defeats its purpose.